Before his company's revenue team connects a buyer-review service to Claude, a systems administrator named Devon is asked a simple question: exactly which functions would the AI be able to call? He needs a complete list for the team's internal documentation.

The G2 MCP server's listing on the Claude marketplace gives the answer. The server offers nine tools:

```
browse_competitive_intelligence
browse_product_buyer_intent
list_categories
list_my_products
list_product_reviews
list_products
show_category
show_product
show_product_review
```

By name, two begin with `browse_`, four begin with `list_` and three begin with `show_`. Devon can copy the nine identifiers into his document along with the listing's description of the server's purpose, which is to bring real-time Buyer Intent and review insights from the G2 platform into AI workflows.